The security notes on YAML frontmatter in Anthropic's Complete Guide to Building Skills for Claude forbid three things. XML angle brackets (< >) are not allowed, as a security restriction. Code execution in YAML is forbidden, and safe YAML parsing is used. Skill names with a "claude" or "anthropic" prefix are also ruled out, because those prefixes are reserved.